**Worked example: from application to access on a Claude Enterprise plan**

Priya is the Primary Owner of a Claude Enterprise organization. Her research team wants to join one of Anthropic's verification programs, which include the Cyber Verification Program (CVP) and access to models that might not be generally available.

She starts at Anthropic's Verification Portal, sees which programs her organization can apply for, and applies. Anthropic approves the application and issues a grant (also called a program) to the organization. The researchers still can't use it, because a grant has to be assigned to a group of people first.

Anthropic creates the role itself for some programs. For this one it didn't, so Priya adds the grant to a role of her own. In the Claude Desktop app (claude.ai works too), she goes to Organization settings > Roles and selects "Add role." On the Details tab she types the Role name "Research access" and chooses the Research group under Groups. She then switches to the Models tab, scrolls to the Grants section, checks the grant's box and selects "Save." Had a suitable role already existed, she could have opened the three-dot menu at the end of its row and selected "Edit role."

One person in the Research group, Tomas, still has no access. On the Members page, his colleagues have the role type "Custom," while Tomas is an Admin with his built-in role. Owners and Admins who keep their built-in role are not covered by custom roles, so the grant doesn't reach him. He needs the role type "Custom" on the Members page to get access through "Research access."